Whether a departing person ever accepted their invitation decides how they are offboarded from Claude Enterprise with the Admin API. Search the members by email first. No match can mean the person had not yet joined, and in that case list the organization's invites, find the one in `pending` state and withdraw it. A match supplies an `id`, which goes into `DELETE /v1/organizations/users/{user_id}` to remove the member, unless they hold an administrative role, which the API can't remove. Any seat that the removed member occupied returns to the organization's pool.